The pilot at an architecture practice looked finished: everyone signed in to Claude Desktop and received their settings. Later, renewal began failing, and Dmitri found `AADSTS90009` among the Microsoft Entra ID errors. He had copied the scope as `api://CLIENT_ID/.default`.

That prefix is the cause. When Claude Desktop authenticates to a bootstrap server (the HTTPS endpoint that returns each user's configuration) in PKCE mode with Entra, the scope must use the bare-GUID form `CLIENT_ID/.default`. The `api://` form works on the initial authorize, which is why testing passed, but fails on the refresh grant with `AADSTS90009` when the client and resource are the same application. Dmitri changes the scopes to:

```
openid offline_access CLIENT_ID/.default
```

`CLIENT_ID` stands for the registration's client ID, with no `api://` in front.